A chess-coaching app stamps the player's remaining clock time into the system prompt before each move. On Claude Opus 5.6, a later request in the game comes back as a 400 error saying that something is "bound to a different conversation".

That error means the request failed the prefix check. When a thinking block is sent back, the Messages API verifies that everything ahead of it is unchanged: the `system` prompt, the `tools`, and the earlier messages. The rewritten clock line changed the `system` prompt, so the check failed. Conversations on Claude Opus 5.6 need to be append-only, which means that the app should leave the prompt alone and append new information instead.

The 400 error is the default behavior, with one exception. A Message Batches item that fails the check gets no error by default, and the API can drop the failing blocks instead.